Routines can be installed once the Phase 4 gate passes, which happens when @Claude can read the repo. The test is to post `@Claude read ONCALL.md from {{repo}}` in the on-call channel, filling in the repo. A companion check, `@Claude what can you access from this channel?`, should produce a list that matches the admin's attached connections. When one of them fails, only the missing piece goes back to the admin, not the full checklist. This is how the On-Call Kit's TAG-SETUP.md confirms that Claude Tag was provisioned correctly.